The organization that creates user profiles and enrollment links for end-customer zero data retention (ZDR) applications has to pass three checks. It is on the Claude API, it is set to **Customer use** in the Verification Portal, and it does not have HIPAA readiness. Failing any one of them rules it out. For most vendors this is the same organization that serves their customers (end customers). When no organization qualifies, the vendor asks its account team.